At a regional insurer's help desk, Beatriz keeps getting the same ticket: staff click to link Microsoft 365 in Claude Desktop, see a list of accounts, and choose the wrong one, even though they are already signed in to Windows with their work account.

For third-party deployments, Claude Desktop v2.26454.0 (2026-10-06) added `microsoftAuthDefaultAccount`. When it was set to `enabled`, Connect on the Microsoft 365 connector on Windows signed in with the work account already signed in to Windows, with no account picker. The default was `disabled`, so an administrator has to set it to `enabled`. The behavior was described for Windows.

The same release added two things to the Microsoft 365 connector that help with leftover tickets: a line showing the signed-in account, and a "Use a different account" button for someone who needs another one.